**Q: We're an API customer and use Claude Code through the Claude Console. A colleague sent me to claude.ai/analytics/claude-code for our numbers. Is that the right place?**

No, that link belongs to the Claude for Teams and Claude for Enterprise plans. API customers who use the Claude Console have a Claude Code analytics dashboard of their own at platform.claude.com/claude-code. It includes usage metrics, spend tracking and team insights. The Developer, Billing, Admin, Owner and Primary Owner roles can open it. Keep in mind that contribution metrics, the GitHub-based counts of pull requests and lines shipped with Claude Code assistance, are a public beta for Teams and Enterprise plans, and usage through the Claude Console API isn't included in them.